Filtering models by lifecycle stage, and reading lifecycle stage fields, reached the `/v1/models` endpoint in the Anthropic CLI (`ant`) on 2026-10-07 with release 1.39.0, which also brought the model `claude-haiku-5-5`. Going back in time, 2026-09-28 and release 1.36.0 brought `claude-sonnet-5-5`, 2026-09-22 and release 1.35.0 brought `claude-opus-5-5`, and 2026-07-24 and release 1.21.0 brought `claude-opus-5`.